Mei handles customer and supplier records at a furniture wholesaler. Some days she looks up an existing record, other days she adds a new one or corrects details that have changed. She wonders which of these jobs an accounting plugin for Claude covers.

Contacts have their own group of tools in the Jaz Accounting plugin, and its Claude marketplace listing shows these:

```
list_contacts
search_contacts
get_contact
get_contact_signals
create_contact
update_contact
```

Their names line up with her tasks. For finding records there are `list_contacts`, `search_contacts` and `get_contact`. For adding and changing them there are `create_contact` and `update_contact`. The listing also includes `get_contact_signals`, shown by name without further description.